Forecasting a law exam from a professor's earlier papers requires context about the student's course as well as the papers themselves. Past exams can be supplied as PDF files, as pasted text or as paths, and the student may optionally add the current syllabus to show the material covered so far. Details of the class, professor, exam format and any captured syllabus come from `~/.claude/plugins/config/claude-for-legal/law-student/CLAUDE.md`. Loading that file is how the exam-forecast skill of the law-student plugin, in Anthropic's claude-for-legal repository, begins its work.